A Zoom cloud recording's files come in multiple formats, so code has to tell them apart. The Recording & Transcription guide in the Zoom plugin for Claude groups four values this way:

```javascript
const audioFormats = ['M4A'];
const videoFormats = ['MP4'];
const transcriptFormats = ['TRANSCRIPT', 'VTT'];
```

For sound alone, the guide points to `M4A`. Video, with its audio included, is `MP4`. A transcript in JSON is `TRANSCRIPT`, while captions in WebVTT format are `VTT`. Each value appears in the file's `file_type` field.